Bypassing the cache when fetching web content through the Claude API is an option introduced in `web_fetch_20260309`. Before it, `web_fetch_20260209` added dynamic content filtering over `web_fetch_20250910`; after it, `web_fetch_20260318` added response-inclusion control. A later date doesn't retire an earlier one, since new and old versions remain current. This arrangement for the web fetch server tool is described as capability-keyed versioning.